**Q: Some weeks one of my sectors is totally quiet, and other weeks hardly anyone discloses valuations. What does S&P Global's funding-digest skill put on the slide then?**

The skill, from the anthropics/financial-services repository, handles both cases. A sector with zero funding rounds is stated explicitly on the slide as "No transactions recorded in [Sector] during the period", because absence of activity is itself informative. When pre-money and post-money valuations are undisclosed for most transactions, the skill calls for three changes. A footer annotation notes the data limitation, the deals table shows "—" for the missing values, and the Avg Pre-Money stat card (one of the large-number callouts in the top row) switches to a different metric such as Median Round Size.